**Q: A colleague told me that asking Claude Cowork for only the "top three" points gives better meeting prep than asking for everything. True?**

Your colleague's advice matches Anthropic's Claude Cowork product guide, which says that asking for the "top three" rather than a dump forces better prioritization. Its example prompt requests "the three things I should go in knowing and the two open questions to raise." The guide also advises naming the people, the topic and the timebox, as the example does with "a meeting at 2pm with Sarah Chen from Acme about the Q3 partnership review." It adds that the more specific you are about what decision the meeting is about, the more useful the synthesis will be.